**How to Report a Conduct Problem in the Claude for Financial Advisors Repository**

These steps follow the Code of Conduct in Anthropic's GitHub repository anthropics/claude-for-financial-advisors, which holds the Claude for Financial Advisors plugin.

1. **Check that the Code of Conduct covers the setting.** It applies to all project spaces: issues, pull requests, discussions, and any other communication channel associated with the project. It also covers a person who is representing the project in public spaces.

2. **Compare what happened with the list of unacceptable behavior.** That list includes harassment, intimidation or discrimination in any form; trolling, insulting or derogatory comments, and personal or political attacks; harassment whether public or private; publishing someone else's private information without explicit permission; and other conduct that could reasonably be considered inappropriate in a professional setting.

3. **Note that witnesses may report as well.** The reporting path is open both to people who experience unacceptable behavior and to people who see it happen.

4. **Pick a channel.** Contact a project maintainer directly through GitHub. Opening an issue is the alternative, for reports that do not need to be private.

5. **Understand the limits on confidentiality.** Reports are reviewed and treated as confidentially as the reporting channel allows, so the choice of channel affects how private a report stays.

One practical caveat comes from the repository's README, which describes the project as a reference implementation that is not actively maintained or monitored and says that issues and pull requests may not receive a response.